**One question, two tool calls**

"I'm packing for a three-day trip to Denver. What's the weather today and over the next few days?" holds two needs. When `claude-sonnet-5` receives it through the Claude API with several tools (functions it can ask your code to run), it reads each tool's description and maps each need to the one that fits. The selection and the order are Claude's, and the calls may come in a single turn or in successive turns. Today's conditions go to `get_weather`, described as current weather for a city, and the days ahead go to `get_forecast`.